**All pending calls answered, then a `session.error`, then `retries_exhausted`. What happens to the scripts when I send something new?**

The server ends all of them. With async tools in Claude Managed Agents (beta), answering the last call that waits on you makes the server start to run the thread again. An `exhausted` error from outside a model request, which is a `session.error` whose `retry_status` has the type `exhausted`, can come right then. The thread goes idle with `retries_exhausted` even though scripts are open, an exception to the usual pattern in which a stop's own reason appears once no script is open. Those scripts last only until the thread next runs. At that point the server ends each one and closes its open calls with `is_error` set to `true`.